An overnight job writes product descriptions for a furniture shop with Claude. After seeing an occasional dropped connection and a few server errors, the developer began writing a loop that sleeps longer after each failure and resends the request.

The Anthropic Python SDK for the Claude API already does this. It automatically retries connection errors and HTTP responses with status 408, 409, 429, or 500 and above. It uses exponential backoff, meaning that the wait grows between attempts, and the default is 2 retries. A client built with no retry settings has this behavior:

```python
import anthropic

client = anthropic.Anthropic()  # 2 retries by default
```

The hand-written loop would duplicate that logic for those failures. If the overnight job needs more attempts, the developer can raise `max_retries` on the client or set it for one call through `with_options()`.